`print_classification`, called by `claude-haiku-5-5` in the Claude Cookbook's JSON extraction recipe (April 3, 2024, Python), held a score for every one of the five categories offered in the prompt. The input was "The new quantum computing breakthrough could revolutionize the tech industry." The returned scores do not add up to 1.0.

```json
{
  "categories": [
    {"name": "Technology", "score": 0.95},
    {"name": "Business", "score": 0.3},
    {"name": "Politics", "score": 0.02},
    {"name": "Sports", "score": 0.01},
    {"name": "Entertainment", "score": 0.02}
  ]
}
```